To confirm that a local MCP tunnel came up in the Claude Platform quickstart (research preview), search two container logs after launching the stack. The `mcp-proxy` log should contain "route configured", and the `cloudflared` log should contain "Registered tunnel connection". On macOS and Linux the filter is `grep`, and on Windows PowerShell it is `Select-String`:

```powershell
docker compose up -d
docker compose logs mcp-proxy | Select-String "route configured"
docker compose logs cloudflared | Select-String "Registered tunnel connection"
```